Running Anthropic's computer-use-best-practices demo (anthropics/claude-quickstarts) on Google Cloud or AWS takes an install beyond `requirements.txt`, which omits the SDK's optional dependencies. Google Cloud goes through `AnthropicVertex` and needs `pip install "anthropic[vertex]"`. AWS goes through `AnthropicBedrock` and needs `pip install "anthropic[bedrock]"`. The values that name these routes are `"vertex"` and `"bedrock"`, alongside the first-party default `"anthropic"`, and the field that holds the choice is `cfg.provider`.